# Briefing: Cost of Revenue and R&D in the initiating-coverage Model

**Context.** Step 3, Model Operating Expenses, follows the revenue build in Task 2 of the initiating-coverage skill. The skill is part of the equity-research plugin in Anthropic's `anthropics/financial-services` repository, and Task 2 produces an Excel financial model. This briefing covers the first two expense parts.

**Cost of revenue.** The skill has Claude split cost of goods sold (COGS) into four components: product costs, which cover materials and manufacturing; shipping and logistics; service delivery costs; and other direct costs. These costs are then tied to revenue in three ways. COGS is calculated as a percent of revenue, gross margin is modeled by year, and the figures link to the Assumptions tab.

**Research and development.** R&D has its own table template:

```
Research & Development  2021A   2022A   2023A   2024A   2025E   2026E   2027E   2028E   2029E
R&D Headcount           XX      XX      XX      XX      XX      XX      XX      XX      XX
R&D Comp per head       XX      XX      XX      XX      XX      XX      XX      XX      XX
R&D Personnel Costs     XX      XX      XX      XX      XX      XX      XX      XX      XX
R&D Other Costs         XX      XX      XX      XX      XX      XX      XX      XX      XX
Total R&D               XX      XX      XX      XX      XX      XX      XX      XX      XX
% of Revenue            X%      X%      X%      X%      X%      X%      X%      X%      X%
```

Its six rows cover headcount, compensation per head, personnel costs, other costs, total R&D, and that total expressed as a percent of revenue.

**Reading the columns.** The four years from 2021A through 2024A are historical, and the five years from 2025E through 2029E are projected. The revenue templates in Task 2 use this same arrangement of years across the columns.